**I'm a bit nervous about cost. How heavy is `/math-proof:siege`, and can I put a ceiling on it?**

It is heavy. A run of `/math-proof:siege`, the multi-agent skill in Anthropic's math-proof plugin for Claude Code, takes dozens of sub-agent runs, and well over a hundred if all fourteen rounds run. On a subscription, the plugin's README advises checking `/usage` before you start. With an API key, add `--max-budget-usd <amount>` to the unattended `claude -p` command:

```
claude -p "/math-proof:siege problem.md" --model claude-opus-5-5 --effort high \
  --dangerously-skip-permissions --max-budget-usd <amount>
```

The run stops once that much has been spent, and giving the command again resumes it. Use `--dangerously-skip-permissions` only in a disposable container or VM, as a non-root user.